**A long-running job and a short-lived SPIRE token**

A process that calls the Claude API for an hour will outlive many of its identity tokens if it federates through SPIRE. Each JWT-SVID (a signed JWT naming the workload) expires after 5 minutes under SPIRE's default, so something must keep replacing it. That component needs to reach the SPIRE Agent socket, fetch a token for the chosen audience, write it to a file, and repeat the fetch ahead of expiry. The sidecar utility that performs this loop is spiffe-helper.